**Q: If nobody has confirmed a rule is in force, what does gap-surfacer do with the gap instead of flagging it overdue?**

The gap-surfacer skill in the regulatory-legal plugin of Anthropic's claude-for-legal repository tells Claude to mark it 🟡 "Review needed" and attach this note: "If this rule is in force as published, this would be overdue by [N] days. Verify rule status before escalating."

Claude is also told to route the item to `watch`, the category for items with a revisit date, and to keep it out of the active overdue and due-soon buckets. The `watch` revisit cadence forces a check of the rule's status before the item can resurface as a compliance gap.